**`$.process.open` and `view.isScrolledBack` for Claude Code mods**

`$.process.open` and `view.isScrolledBack` are two capabilities for mods that Claude Code 2.1.336 added on December 3, 2026.

```
$.process.open
view.isScrolledBack
```

The first, `$.process.open`, lets a mod hold a long-lived child process. The second, `view.isScrolledBack`, tells a mod when the fullscreen transcript is scrolled away from the bottom.